Log `event.evaluation` to audit tool permissions in Claude Managed Agents; its `type` and `reason_code` are the values worth keeping. Either one may hold something the client does not recognize, so code should branch on the values it knows and pass unknown ones through. Writing out the whole object, as this TypeScript line in a tool-use handler does, preserves unfamiliar values unchanged:

```ts
console.log(event.id, event.evaluated_permission, JSON.stringify(event.evaluation))
```